**What is the data handling status of turning off thinking on the Claude Messages API?**

Turning off thinking, which makes a supported Claude model answer with no up-front reasoning, is eligible for zero data retention. That eligibility has a condition: restrictions apply to Covered Models. The feature is also HIPAA eligible. The endpoint this covers is `/v1/messages` with the `thinking` parameter.

One related item falls outside HIPAA eligibility. Thinking titles aren't eligible, and a HIPAA-enabled organization gets a 400 error if its request sends the `thinking-display-titles-2026-12-01` beta header.